"Tool use with Claude" is a module of the Claude Academy course "Claude with Google Cloud's Vertex AI". It covers tool functions, tool schemas, handling message blocks, sending tool results, multi-turn conversations with tools and using multiple tools. Its later lessons are The batch tool, Tools for structured data, The text edit tool and The web search tool, and a quiz on tool use ends the module.